Eval money keeps disappearing at a freight broker whose Claude API tool sorts carrier emails. Each configuration that was expected to be cheap gets tested and comes in above the price of the best passing one. The expectations came from the developer's assumptions about how many tokens each model would use.

This is under-pruning. A model × effort cost walk enters a cell, one model tier at one effort level, only when it projects below the incumbent's cost c*, the cost of the cell most recently promoted for passing the quality floor. Projections that run low let in cells that should have been set aside. Early projections in one measured program ran about 2× optimistic. For that reason cell costs are never projected from priors alone: the broker should multiply the tier's token prices by a token profile measured at the candidate's effort.